**Required input for a gift pyramid in the Claude app**

A gift pyramid, the tiered breakdown of the donations a fundraising campaign needs, requires only one input when Claude draws it in the Claude app: the goal number. There is nothing to upload. The user types the numbers directly in the prompt, for example by writing that the organization is thinking about a $2M capital campaign, and that goal is enough for Claude to produce the shape.